Lining up an issuer's details against ratings methodologies and peer benchmarks is the job that a Claude marketplace listing calls Ratings Advisory. A separate job, getting a quick read on credit health to inform engagement and credit structuring, goes under the label Relationship Management. The listing that offers support for both of these jobs is Moody's Credit MCP.